# Reference card: Agent Skill support by product

Agent Skills come in two kinds. *Pre-built* Skills are Anthropic's own, covering PowerPoint, Excel, Word and PDF work. *Custom* Skills are the ones you write, each built around a `SKILL.md` file.

| | Claude API | claude.ai | Claude Code |
| --- | --- | --- | --- |
| Pre-built document Skills | Yes | Yes | No |
| Custom Skills | Yes | Yes, with conditions | Yes |
| Installing a custom Skill | Create and upload through the Skills API (`/v1/skills` endpoints) | Upload a zip file | Place a directory on the filesystem |

**Reading the claude.ai column.** The two kinds ask very different things of the user. Pre-built Skills involve no setup, and they are active whenever a user creates documents. A custom Skill has three conditions: it arrives as a zip file, the account is on a Pro, Max, Ultra, Team or Enterprise plan, and code execution is enabled.

**Reading the Claude Code column.** Nothing is sent to an API. The directory's location sets its role:

- `~/.claude/skills/` is for personal Skills.
- `.claude/skills/` is for project Skills.

The "No" in the first row matters when planning document work. A Word or Excel task that a pre-built Skill handles on claude.ai or the Claude API has no such pre-built Skill behind it in Claude Code.

**Reading the Claude API column.** Only a custom Skill needs the upload step. A pre-built Skill is referenced directly by its `skill_id`. Both kinds need the code execution tool in the request.